A sales director named Tobias is reading an NDA review that his company's counsel shared with him in Claude Docs, where teams edit documents together inside Claude. The review doesn't address what happens if the prospect brings in a subcontractor. Tobias wants the lawyer's answer, and he'd like the question to sit beside the paragraph it concerns.

A comment addressed to the author does this. With the edit access he was given, he follows four steps:

1. Select the relevant text in the doc.
2. Click **Comment**.
3. Uncheck **Send to Claude**.
4. Post the question.

Unchecking **Send to Claude** is what makes the comment a question for the review's author. The lawyer can then answer in the thread and, if the review needs a change, have Claude make it.